Changing the substance of the Model Context Protocol (MCP) Governance Working Group's charter takes agreement at two levels, in a fixed order. The Working Group reaches consensus on the proposal, and afterwards the Core Maintainers must approve it. The proposal itself comes from either a Lead or a Core Maintainer. This route rests on the charter amendment process that applies to every MCP group.